**A 1.5-second shared limit among Claude Code hooks**

One Claude Code event gives all of its hooks just 1.5 seconds between them, and the hook type makes no difference. More time is available by setting a longer per-hook `timeout`, in seconds, in your settings: the shared allowance then grows to equal it, with 60 seconds as the ceiling. A value of `"timeout": 30`, for instance, lifts the allowance to 30 seconds. The event with this rule is `SessionEnd`.